**Do I need a separate method or a special system prompt for the summarizing call in Python, or is it like a normal Claude turn?**

It is the same method. In Anthropic's Python example for keep-tail compaction (Claude API beta, which summarizes older turns and keeps recent ones verbatim), both calls use `client.beta.messages.create` with the same `model`, `system=SYSTEM` prompt and beta.

```python
history: list[BetaMessageParam] = []

# Ordinary turn, after appending the user message
response = client.beta.messages.create(
    model="claude-opus-5-6",
    max_tokens=8192,
    system=SYSTEM,
    betas=["compact-2026-09-04"],
    messages=history,
)
history.append({"role": "assistant", "content": response.content})

# Compaction call
summary = client.beta.messages.create(
    model="claude-opus-5-6",
    max_tokens=16000,
    system=SYSTEM,
    betas=["compact-2026-09-04"],
    messages=older,
    compaction={"type": "summarize"},
)
```

Ordinary turns use `max_tokens=8192` and append the full `response.content` to the history, typed with `BetaMessageParam` from `anthropic.types.beta`. The compaction call uses `max_tokens=16000`, sends only `older` (the messages before the cut) and adds `compaction={"type": "summarize"}`.